**`environment_variable` credentials in Claude Managed Agents vaults**

An `environment_variable` credential stores an API key that a Claude Managed Agents job uses. It lives in a vault, the place where session credentials are kept. The real key is substituted at egress, meaning as a request leaves the sandbox. Inside the sandbox, where the agent's tools execute, only a placeholder is visible, never the key's actual value.